**How Claude Code treats a gateway behind `ANTHROPIC_BASE_URL`**

An LLM gateway is a server that sits between Claude Code and the model provider, which is called the upstream. When `ANTHROPIC_BASE_URL` points at a gateway, Claude Code assumes the gateway speaks the Anthropic format. It sends the gateway the beta headers and request body fields that it sends to `api.anthropic.com`.

A small group of diagnostics and defaults is held back for direct connections. The members of that group change from release to release, so a gateway operator should not build anything that relies on them. Fine-grained tool streaming is one such default. It is off whenever requests go through a custom base URL, and a gateway sees it once developers set `CLAUDE_CODE_ENABLE_FINE_GRAINED_TOOL_STREAMING=1`.

A capability that adds a field to the request body normally comes with a beta header, and the two travel as a pair. Three gateway behaviors break the pair:

- Removing the header while letting the body through produces `400` errors.
- Sending an Anthropic-format body to an upstream that uses a different schema also produces `400` errors.
- Rewriting or redacting the body for content inspection has the same effect as stripping, so a gateway should inspect requests without modifying them.

Some capabilities depart from the pairing. Extended context and interleaved thinking are requested through beta headers alone, with nothing added to the body. If the gateway strips the header, the upstream never learns that the capability was requested, and the feature becomes unavailable without any error. The remedy is to forward `anthropic-beta` verbatim.